**The Compliance page and HIPAA compliance card on Claude Platform on AWS**

**Compliance** is the Claude Console page where you turn on the Compliance API for Claude Platform on AWS. **HIPAA compliance** is a separate item: a card on the Data retention page at `platform.claude.com/data-controls/retention`, meant for organizations that have an active private offer. Both are limited to the Admin role. Once HIPAA readiness is enabled for an organization, the configuration is permanent and an administrator can't disable it.